**Declaring tool arguments in JSON Schema draft-07 on an MCP server**

A server author who wants a tool's arguments described in JSON Schema draft-07 has to say so explicitly, because Model Context Protocol (MCP) tools in specification version 2026-07-28 default to the 2020-12 dialect when no dialect is named. The declaration belongs inside the tool's `inputSchema` object, in the `$schema` field:

```json
{
  "name": "calculate_sum",
  "description": "Add two numbers",
  "inputSchema": {
    "$schema": "http://json-schema.org/draft-07/schema#",
    "type": "object",
    "properties": {
      "a": { "type": "number" },
      "b": { "type": "number" }
    },
    "required": ["a", "b"]
  }
}
```

Removing the `$schema` line returns this `calculate_sum` definition to JSON Schema 2020-12.